**Where did my streamed thinking text go on newer Claude models?**

*I thought thinking always streamed readable text. On Claude Opus 4.7 my `thinking_delta` events have none. Why?*

The text in `thinking_delta` events depends on the thinking display setting, and the default explains what you see. On Claude 4.7 and later models, and on Claude Mythos Preview, that default is `"omitted"`, under which the deltas carry no text.

To show something readable in your Messages API stream, choose `"summarized"`. The deltas then hold a summary of Claude's reasoning. Timing varies with the model: the summary either streams as Claude thinks or arrives once the reasoning has finished. A UI built on `"summarized"` should therefore not assume that text appears continuously during thinking.